**Why S3 resources fail at session creation or at every sandbox start**

A 400 error on create-session, or a sandbox that fails at each start with `s3_mount_error` or `s3_copy_error`, can point to the runtime in Claude Managed Agents on Amazon Bedrock (beta). The sandbox named in `environment_id` has to be an AgentCore Runtime on platform version V2, or an endpoint of one, with an image that supports S3 folders and files. A 400 error also occurs when S3 folders and files are off for the account, in which case ask your AWS contact. These conditions, along with an enabled `read` tool on the agent, govern `s3_mount` and `s3_object` resources.